**Linked billing and where a request runs**

Linked billing sends the charge for a Claude API request to a customer's Claude organization, while the request itself executes in the organization of the company that operates the app. Six of the operator's settings therefore govern it:

* rate limits
* usage tier
* model access
* service tier
* data retention
* encryption keys

The feature is part of Claude Platform OAuth and is in beta.